Substitute solutions, in the competitive-brief skill of Anthropic's product-management plugin, are entirely different ways users solve the underlying need. The skill gives three examples: hiring a person instead of buying software, using a general-purpose tool such as Excel or email instead of a specialized one, and outsourcing the process entirely. Substitute solutions are listed last among the skill's four levels of the competitive set.